**A resolved address is an allowed address**

Consider a hostname on a sandbox's allowed list whose DNS someone untrustworthy controls. Any address that the name resolves to becomes reachable, and no set of blocked ranges stands behind the list as it does in the default egress mode. The safeguard is to list only hosts with DNS you trust. This applies to Claude Managed Agents (beta) sandboxes on GKE with Dataplane V2 when the `cma-sandboxes` Helm chart has `egress.mode` set to `fqdnGke` and reads its hosts from `egress.fqdnGke.hosts`.